In Anthropic's Legal Productivity Plugin, the compliance-check skill asks three questions to identify which regulations govern a data subject request, that is, an individual's request concerning their personal data. The first is where the data subject is located. The second is which laws apply based on the organization's presence and activities. The third is what the specific requirements and timelines are. These questions make up the second step of the skill's intake, after the request type has been identified.